**Always allow as an organization limit on Microsoft 365 tools**

**Always allow** is one of three organization-wide settings for a tool in Claude's Microsoft 365 connector on Team and Enterprise plans. It lets members choose how Claude uses the tool, as far as the organization's other settings and Anthropic's limits permit. In **Auto**, Claude can use the tool without asking. The effect can be immediate: for a member who had already chosen **Always allow** for that tool, Claude can stop asking right away.